**Q: How can I verify in Python that Claude really issues several tool calls in one response?**

Ask something that needs independent lookups, then count the `tool_use` blocks. This test uses the Claude API's Python SDK with `claude-opus-5-6` and assumes `tools` defines `get_weather` and `get_time`. Set `ANTHROPIC_API_KEY` in your environment first.

```python
client = Anthropic()
messages = [
    {
        "role": "user",
        "content": "What's the weather in SF and NYC, and what time is it there?",
    }
]
response = client.messages.create(
    model="claude-opus-5-6", max_tokens=1024, messages=messages, tools=tools
)
tool_uses = [block for block in response.content if block.type == "tool_use"]
if len(tool_uses) > 1:
    print("Parallel tool calls detected")
```

Weather and time for two cities should trigger parallel tool use. A count above one confirms that Claude made multiple calls in that turn.